A site reliability engineer points her TypeScript Agent SDK agent at one very long text log. The file is over the usual size limits of the `Read` tool, so she has been splitting it into pieces with a shell script before each run.

`Read`, the built-in tool that reads local files, has an optional boolean input field for this case: `allow_large`. It lets Claude read a text file past the usual size limits, provided the session's context window has room for it.

```json
{
  "file_path": "/var/log/app/incident.log",
  "allow_large": true
}
```

Two conditions apply. The field concerns text files, and it depends on the space available in the context window. It also requires Agent SDK v0.3.296 or later, the release that bundles Claude Code v2.1.296, so she needs to upgrade `@anthropic-ai/claude-agent-sdk` if her version is older.